Real-time and streaming connections call for WebSocket transport, while API backends and token auth call for REST transport. The mcp-integration skill in the plugin-dev plugin (anthropics/claude-plugins-official) maps these needs to Model Context Protocol (MCP) server types for Claude Code plugins: the WebSocket one is named ws and the REST one is named HTTP. Its quick reference lists tokens as the authentication method for both.